The Default Workspace is the wrong place for Claude Files API files that must stay separate. Every service account can use it, and so can every user whose organization role allows API access, in addition to whichever workspaces they were added to. Since files are accessible throughout the workspace that holds them, separation takes two steps: put the files in their own workspace, and access them only with API keys scoped to that workspace.